**Changing the level for one run only**

Jonas, a site reliability engineer, once lowered how hard Claude Code works so he could reformat a config file cheaply. The next morning a serious debugging session kept ending early, and he discovered that yesterday's setting was still in force. Now he keeps a sticky note reminding himself to switch it back.

The carry-over happened because a level set with the `/effort` command persists into the next session (max is the exception, being session-only unless set through the `CLAUDE_CODE_EFFORT_LEVEL` environment variable). For a one-time choice, Claude Code offers the `--effort` flag, which takes a level name at launch and applies to that session only:

```
claude --effort low
```

The effort level tells the model how many resources to spend on a task. With the flag, Jonas's quick chore runs at low and his next session is unaffected.